**How can I tell that a memory version was redacted, and what's left on it afterward?**

Check `redacted_at`. On a `memory_version` in a Claude API memory store (beta), that field holds the RFC 3339 time of the redaction, or `null` if the version has not been redacted. Once it is set, four fields become `null`: `content`, `path`, `content_size_bytes` and `content_sha256`. The `created_by` field does not change, so the author of the change remains visible.

`path`, the memory's path at the time of the write, is `null` if and only if `redacted_at` is set. That separates redaction from deletion: an unredacted version with `operation` of `deleted` has null content, size and hash but keeps its `path`.